Seven bus routes, seven ridership trends: a transit planner tried putting them all on one chart and got a tangle of lines. She would rather see one little chart per route, side by side. That layout is called small multiples, and the data-visualization skill in Anthropic's Data Analyst plugin includes a pattern for it. The pattern allows at most three columns and computes enough rows to hold every category.

```python
categories = df['category'].unique()
n_cats = len(categories)
n_cols = min(3, n_cats)
n_rows = (n_cats + n_cols - 1) // n_cols

fig, axes = plt.subplots(n_rows, n_cols, figsize=(5*n_cols, 4*n_rows), sharex=True, sharey=True)
```

With seven routes, the formulas give three columns and three rows. The figure grows by 5 in width per column and 4 in height per row. Because `sharex=True` and `sharey=True` are set, all panels share their axes, so the planner can compare routes on the same scale.